CLAFTS (Claude Drafts), the email-drafting tool Jared Sires built at Anthropic, needed extensive prompt work before it sounded like him. Out of the box, Claude's writing in the tool tended to be longer and heavier on hedging phrases than his own, so he reworked the system prompt until the drafts matched his style. "I've probably gone through hundreds of iterations with CLAFTS in the system prompt to generate different pieces of writing for me," he said in Anthropic's June 5, 2026 article, which does not name the model version.